A contractor at a logistics company runs Claude Code through Amazon Bedrock. After rating a session, he answered Yes to "Can Anthropic look at your session transcript to help us improve Claude Code?" and now assumes Anthropic already has the details of the problem he hit.

It does not yet. On Amazon Bedrock, Google Cloud's Agent Platform, Microsoft Foundry, and signed-in Claude apps gateway sessions, Yes writes the payload to a local archive instead of uploading it. The archive lands under:

```
~/.claude/feedback-bundles/
```

It holds the same payload that an upload would carry: the conversation transcript, any subagent transcripts, and the raw session log file. Nothing leaves his machine until he forwards that file himself, so sharing it takes that extra step on his part.